An editor at a trivia-night question service wants to browse what the generator produced last week. The developer is happy to let her look, as long as she can't launch jobs or remove anything by accident.

On Claude Models on Google Cloud (Anthropic managed), the fit is `roles/claude.viewer`, displayed as Claude Viewer. It bundles every `get` and `list` permission on workspace resources, and those two verbs are the read-only ones.

Looking covers real content as well as names. A viewer can read message batch results through `messageBatches.get` and download files through `files.get`, so the editor can pull the generated questions along with any downloadable files.

If she later wants to try a prompt herself, the role falls short. Claude Viewer can't send messages, which needs `messages.create`, and it can't count tokens, which needs `messages.countTokens`. The developer grants the role on the Google Cloud project.